**URL differences that a Managed Agents vault tolerates**

Suppose an agent in Claude Managed Agents declares an MCP (Model Context Protocol) server at `https://mcp.linear.app/mcp`, while the vault credential was saved with `https://MCP.Linear.app/mcp`. The token is still injected. A slash at the end or a spelled-out default port would be tolerated as well. The reason is that the comparison ignores such details: scheme and host become lowercase, and default ports and trailing slashes are removed. This is the normalized matching applied to the credential's `mcp_server_url`.